Dana volunteers as the web person for a community theater and is building an event sign-up page in jQuery with DevExtreme. Attendees tick boxes for the shifts they can cover, and she wants help setting up those boxes and understanding what each one holds when ticked or cleared.

The devextreme-checkbox skill in the Dx Devextreme plugin fits her question. DevExpress makes the plugin, which is listed in the Claude marketplace. This skill helps developers use the DevExtreme CheckBox component, identified as dxCheckBox, and is meant for questions on topics such as CheckBox configuration and value states. jQuery is one of its five targets, together with Angular, React, Vue and ASP.NET Core Controls.